How many user profiles does a Claude-based offering need, and which customers can it serve with Enterprise Frontier Safeguards (EFS)? Both answers come from one property of the offering. A company that passes EFS on to its own customers, known as end customers, first determines whether the offering is promptable or non-promptable. Most of the EFS requirements follow from that promptable or non-promptable classification, though not all of them do.